**Tracing a security control back to a setting**

To learn which of an organization's effective settings a security control looks at, read the control's entry from the Claude Compliance API security posture endpoint, `GET /v1/compliance/organizations/{organization_id}/security_posture`. The link is the field `setting_name`, whose value matches the `name` of the settings entry being read. Not every control is tied to an entry in the effective settings, so code that joins the two lists has to handle `setting_name` being null for those controls.